**Q: What fields come back for each Workspace from `anthropic_workspaces`?**

Each entry in the `items` list of the `anthropic_workspaces` data source, part of the Anthropic Terraform provider, has ten attributes, all read-only: `archived_at`, `compartment_id`, `created_at`, `data_residency`, `display_color`, `external_key_id`, `id`, `name`, `tags` and `user_profile_id`. Most of them are strings. The exceptions are `tags`, a Map of String, and `data_residency`, a nested set of attributes describing the Workspace's data residency configuration. A map from Workspace name to ID can be built from two of these fields:

```hcl
data "anthropic_workspaces" "all" {}

output "ids_by_name" {
  value = { for w in data.anthropic_workspaces.all.items : w.name => w.id }
}
```